**Q: Need a contractor. Can the Yelp plugin for Claude get me a price quote?**

It can get you as far as requesting one. With the Yelp plugin for Claude, you request a quote from a service professional in two steps: you choose a service, and you answer questions about your project. The plugin's listing in the Claude marketplace describes quote requests as a feature for service pros, and it names finding a contractor as one of the everyday needs the plugin covers. Restaurants get a different action, which is checking reservation availability and booking a table on Yelp where the restaurant is supported.